A teacher who codes on weekends wants his lesson-planning site to turn an outline into a slide deck. He has heard that Claude can do it and wants a checklist of what to have ready before Saturday.

The feature is Agent Skills in the Claude API, which give Claude specialized expertise for tasks like creating documents. The pre-built PowerPoint Skill (`pptx`) creates and edits presentations. Getting started takes four things:

1. A Claude Console account. He can sign up at https://platform.claude.com/ or sign in to an existing one.
2. A way to authenticate. Signing in with the `ant` CLI is recommended for local development, and an API key is another option.
3. A client SDK for his programming language, or else `curl` and `jq`.
4. Basic familiarity with making API requests.

Because `curl` and `jq` are an accepted alternative, he can begin without installing an SDK.